**First time optimizing a workflow run: what order do I do things in?**

*New to Claude Managed Agents. My dynamic workflow run finished but cost more than I hoped. Do I start by rewriting the prompt?*

Editing comes last. For improving the quality, cost or speed of a finished run in Claude Managed Agents (beta):

1. Read what costs no paid turn: the phases in `workflow_run.created`, each thread's first input, and the `system` of agents the workflow defined.
2. Ask the agent to print the workflow that run used. This is a paid turn, and the result is the agent's copy, not a record.
3. Edit the agent or your client code.

If you skip step 2 or can't get the workflow, you can still make the change, but it is an inference from the run's events and threads.